**Q: Is there one Claude Code setting that stops people from dropping their own skills, agents, and hooks into a repo or their user config?**

Yes, the managed setting `strictPluginOnlyCustomization` provides this customization lockdown. An administrator deploys it in Claude Code managed settings, and it blocks skills, agents, hooks, and MCP servers that come from user and project sources.

Plan for one side effect before you roll it out. Locking skills with `strictPluginOnlyCustomization` also stops the skills your developers enable on claude.ai from syncing to Claude Code. Anyone who relies on those synced skills will be affected along with those who keep skills in user or project sources.